**ScheduleMeetings tag, Zoom Revenue Accelerator API**

ScheduleMeetings is the smallest of the six tags, or operation groups, in the Zoom Revenue Accelerator API, because it has a single operation. That operation lists scheduled meetings:

```
GET /zra/scheduled
```

Its operation ID is `Listallscheduledmeetings`, written with only the first letter capitalized. The tag appears in the Revenue Accelerator endpoint inventory of the partner-built Zoom plugin in the anthropics/knowledge-work-plugins repository.